# How to read an RBAC role's permissions with the Anthropic Terraform provider

The Anthropic Terraform provider, which is in public beta, includes a data source called `anthropic_rbac_role_permissions`. It lists the permissions held by a single RBAC Role.

**1. Declare the provider.** The source address is `anthropics/anthropic`, the only official address for this provider, and `terraform init` installs it from the Terraform Registry.

**2. Name the role.** The one required argument is `rbac_role_id`, a string holding the ID of the RBAC Role.

**3. Choose how much to fetch.** The optional number `max_items` sets the maximum number of items to fetch. Leaving it out, or setting it to 0, fetches every item.

```hcl
terraform {
  required_providers {
    anthropic = {
      source = "anthropics/anthropic"
    }
  }
}

variable "role_id" {
  type = string
}

data "anthropic_rbac_role_permissions" "role" {
  rbac_role_id = var.role_id
  max_items    = 20
}

output "permissions" {
  value = data.anthropic_rbac_role_permissions.role.items
}
```

This configuration fetches at most 20 items.

**4. Read the result.** Permissions arrive in the read-only `items` list. Every entry pairs an `action` string, the action the permission grants on the resource, with a `resource` object that says what the permission applies to. The words that can appear in `action` depend on the kind of resource, so look at `resource` before interpreting `action`.

**5. Identify the resource kind.** `resource` is a tagged union, meaning that it is one of several kinds and the kind decides which identifier fields are present. There are five kinds: `all_connectors`, `connector`, `connector_scope`, `connector_tool` and `organization`.

Because the provider is beta pre-release software, Anthropic notes that breaking changes may require updates to your configuration.